A music-licensing request router on Claude Sonnet 5 starts at low effort, then steps up and gains a tool. The developer would like to reschedule that step to save money but fears that labels will get worse.

An effort switch and an added tool both break the prompt cache, and Anthropic's August 2026 triage-agent test on Claude Sonnet 5 varied when they happened relative to compaction, the summarizing of earlier turns. Accuracy barely moved. The arm with no changes, the arm with mid-session changes, and the arm that changed on the first request after compaction each averaged 14.2 of 20 labels. The arm that changed on the request triggering compaction averaged 14.7.

Cost did move: $0.81 USD, $0.95 USD, $0.75 USD, and $0.92 USD per session, in that order. For a similar workload, the developer can pick the timing on cost and confirm accuracy on the router's own labels.